While reading a Model Context Protocol (MCP) governance page, a community moderator finds a misspelled word and, two lines later, a rule she thinks should cover more contributors. Both fixes are only a few characters long, so she plans to submit them together as cleanup.

The MCP Governance Working Group would treat them differently. Its charter separates editorial changes, which Leads can make autonomously with a documented rationale, from substantive ones, and it keeps the editorial category narrow on purpose. Typos, clarifications, broken-link fixes and rewordings that do not change meaning are editorial. Anything that alters the meaning, scope or applicability of an existing rule is substantive.

Her spelling fix is editorial. Widening who the rule covers changes its applicability, so it is substantive however small the edit looks. It has to start with working group consensus and follow the approval route for that document.